Building a new skill, improving one that already exists and measuring how a skill performs are three tasks that a single Claude marketplace plugin handles. That plugin is called Skill Creator. Its marketplace description opens with the sentence "Create new skills, improve existing skills, and measure skill performance," and its page is found at claude.com/marketplace/plugins/skill-creator.